Four model names sit in front of a developer who is building a curriculum-planning tool for music schools, and she has no test results yet to tell them apart. She needs a sensible default and a rule for when to move off it.

On Claude Platform, the starting point for most workloads is Claude Opus 5.6 (`claude-opus-5-6`). She builds on that model and writes evals, meaning test cases that score the output. Claude Fable 5.2 (`claude-fable-5-2`) is the choice in two cases: when the work involves demanding reasoning or long-horizon agentic tasks, or when evals on Claude Opus 5.6 at higher effort still fall short. So if her lesson plans score poorly, she first retries Claude Opus 5.6 at higher effort, then switches. One check applies to both models: an organization that uses zero data retention should review the data retention requirements before choosing either.